Two XML files are in storage, yet Claude opens just one of them before offering help with a support ticket. It lists `/memories`, sees `refund_policies.xml` alongside `customer_service_guidelines.xml`, and requests the guidelines. Those tell it to use empathetic language and to call customers by their first name, and Claude bases its help on them. This list-then-read sequence illustrates on-demand retrieval with the memory tool, a Claude API feature for Claude 4 and later models.